Code that needs to inspect Claude's reply, or adjust the conversation between API calls, gets one opening per turn: after the response arrives and before the following request goes out. That opening is the loop body of the Claude SDK tool runner (beta), an iterable that executes tools for you. The order never changes: a Messages API request built from the current state, the response handed to your code, your code running, and then a test of whether the message history was altered.